Hana, a staff accountant, has avoided letting any tool fix her revenue workbook. She signs off on the numbers, and she fears opening the file to find that a balance changed without her knowing why. So far she has saved a backup copy before every experiment and compared cells by eye.

Claude in Excel keeps her in control when it finds a problem. It shows what is wrong along with the math, explains the fix it recommends and what will change, and then waits. Nothing is modified until she confirms. If Claude flags a duplicate entry behind a reconciliation gap, Hana can read the calculation in the sidebar and verify the logic herself. When she is satisfied, a short reply is enough:

```
Yes, go ahead.
```